**What counts as an exception in the Claude for Manufacturing morning report, and how does it know which customer commitment is hit?**

The `daily-production-report` skill in Anthropic's plugin lists late jobs, machines down, material shortages and quality holds. Each comes with its impact on a commitment, because an exception with no stated consequence is not actionable. Claude reads the commitment through the work order's `sales_order`.

Where the data holds no link from work order to sales order, the report says once, with the count affected: *"commitment impact not traceable: no work order to sales order link in the ERP"*. The skill tells Claude never to infer the order from part and customer.